**A round's hypothesis**

The hypothesis is the unit of a round in eval hill-climbing on a Claude-powered app: a single explanation of why cases fail. "One idea per round" limits the number of hypotheses, not the number of edited locations, so a patch for one hypothesis may touch several places. What the rule excludes is stacking unrelated edits. If such a stack helps, there is no telling which part did the work, and if it hurts, there is no telling which part to revert.